Each month Gabriel, a finance analyst, is asked how much of the company's Claude spending went to meetings work and how much to the research group's science tool. He also wants to tie costs to labeled chats and sessions. So far he has estimated these splits in a spreadsheet.

The usage and cost reports, which a developer on his team can pull with the Anthropic TypeScript SDK, gained what he needs in two releases. Version 1.21.0, released on 2026-12-14, added chat and session tags to the reports and added Claude Meetings to their product filter, which narrows a report by product. Version 1.23.0, released on 2026-12-18, added Claude Science to that same filter. On version 1.23.0 or later the team has all three additions, while 1.21.0 and 1.22.0 include the tags and Claude Meetings but not Claude Science.